**Q: Does SEP-2567 alone make MCP stateless?**

No, it takes two proposals. SEP-2567, the Model Context Protocol (MCP) proposal created on 2026-03-11, removes sessions and the `Mcp-Session-Id` header. Its complement, SEP-2575, removes the `initialize` handshake. In session-based MCP, `initialize` settled once per session which protocol version was in use and which optional capabilities each side supported, and that result was assumed for the session's duration. SEP-2575 carries the protocol version and capabilities on each request instead. Combined, SEP-2575 and SEP-2567 make MCP stateless at the protocol layer. SEP-2567 records the design as accepted; the current MCP specification and changelog hold the authoritative requirements.